**Converting a hand-run Claude Managed Agents session into a scheduled deployment. Do my `vault_ids` and `resources` need a new format?**

They carry over as they are. CreateDeployment supports optional session config, including `resources`, `vault_ids` and `budget`, the same way CreateSession does. `vault_ids` still points to vault credentials, `resources` still takes entries such as a GitHub repository, and a budget `amount` is still a string in cents, so `"500"` is $5.

```json
{
  "name": "Weekly triage",
  "agent": "agent_abc123",
  "environment_id": "env_abc123",
  "vault_ids": ["vlt_abc123"],
  "budget": {
    "type": "limit",
    "max_list_cost": { "amount": "500", "currency": "USD" }
  },
  "schedule": { "type": "cron", "expression": "0 20 * * 5", "timezone": "America/New_York" }
}
```

The `managed-agents-2026-04-01` beta header applies to both endpoints.